**`cma-server`: what is it responsible for, and where does it put its data?**

`cma-server` is the server component of self-hosted Claude Managed Agents. It serves the API, runs the agent loop, and calls your inference provider (the Claude API by default) whenever the agent needs the model. It also stores agents, sessions, and each session's history.

That data goes into a database, which must be PostgreSQL 16 or later. The server can run without one, but it then keeps its data in memory and a restart erases it, so attach a database for anything you intend to keep. One job is outside its scope: the server never runs an agent's shell or file tools, which workers run in your sandboxes.